An endpoint administrator at a mining company looks after a large fleet of laptops. She pushes settings to them centrally, and a few machines at a remote site sit on a network cut off from the internet. Configuring a new app by hand on each one is out of the question.

Claude Desktop on AWS, Google Cloud, or Microsoft Foundry deploys like any app she already manages, according to Anthropic's announcement of June 22, 2026. She exports policy templates from the setup UI and pushes them through Intune, GPO (Group Policy), or Jamf, whichever her team uses.

For the isolated machines, Anthropic provides an offline installer that covers air-gapped environments, the term for systems separated from outside networks. Both options are part of deploying Claude Desktop organization-wide within the systems a company already has.